Settled on Claude Mythos 5.2 as its model, a brewery-software company is building an agent that talks with brewers while long fermentation-data pulls complete. The remaining question is where to send the requests, and the company's first instinct is Claude Platform on AWS.

That combination is not listed. The talking-while-waiting behavior is async tools in Claude Managed Agents, a beta feature, and Claude Platform on AWS lists no Mythos model for it. Claude Mythos 5.2, Claude Mythos 5.1, and Claude Mythos 5 support async tools on the Claude API and on Claude Models on Google Cloud (Anthropic managed), so the company picks one of those two.

On either platform, requests carry the beta header `managed-agents-2026-04-01`, and the session is created with `async_tools` set to `{"type": "enabled"}`. Staying on AWS would mean switching to a model listed there, such as Claude Opus 5.6 or Claude Fable 5.2.